Two edits can travel in one request: recording an account suspension on a Claude Platform user profile and deleting its `trial_cohort` metadata key. The suspension is the value `"suspended"` for `account_status` in `external_user_details`, and the deletion is an empty string for the key. In the Anthropic Python SDK, with the profile's ID in `profile_id`, pass both to `client.user_profiles.update`:

```python
client = anthropic.Anthropic()

updated = client.user_profiles.update(
    profile_id,
    metadata={"trial_cohort": ""},
    external_user_details={"account_status": "suspended"},
)
```